# Worked example: having Claude Code call a dice tool on your machine

Suppose an MCP server, a program that gives Claude callable tools, is already running through `node server.mjs` at `http://localhost:3000/mcp`. It uses Streamable HTTP and offers one tool, `roll_dice`. The goal is to connect it to Claude Code, Anthropic's command-line coding tool, and get real rolls back. Claude Code must be installed and signed in, and all commands below run in a second terminal from the server's project folder.

Registration follows the form `claude mcp add --transport http <name> <url>`:

```bash
claude mcp add --transport http quickstart http://localhost:3000/mcp
```

Claude Code answers `Added HTTP MCP server quickstart with URL: http://localhost:3000/mcp to local config`.

That line confirms where the entry was saved. To learn whether the server responds, run `claude mcp list`, which connects to each registered server as a health check:

```text
Checking MCP server health…

quickstart: http://localhost:3000/mcp (HTTP) - ✔ Connected
```

An error here is the cue to check that the `node server.mjs` process is still alive.

For the call itself, `claude -p` runs one prompt, prints the answer and never opens an interactive session. Adding `--allowedTools` with the tool's Claude Code name lets Claude use it without pausing to ask:

```bash
claude -p "Roll three 20-sided dice using the quickstart server and tell me each roll and the total." \
  --allowedTools "mcp__quickstart__roll_dice"
```

One run reported rolls of 12, 4 and 5 for a total of 21, and yours will differ because the rolls are random. The same request works in your own words inside an interactive `claude` session, where, without `--allowedTools`, Claude Code asks your permission before calling `roll_dice`.